To have notes taken in an online meeting such as a Google Meet, a user can tell Claude to dispatch a notetaker to that meeting. A subscription plan is needed before the notetaker can be sent to an online meeting. The feature belongs to Meeting.ai, the connector in the Claude marketplace for recording, reading, and sharing meeting notes with Claude.